How many tokens one turn used, and how efficient prompt caching was on it, can be read straight from the terminal while the computer-use-best-practices agent runs. This macOS quickstart in Anthropic's claude-quickstarts repository shows three token counts (`in`, `cache_read`, `out`), a `cache_eff` percentage for prompt-cache efficiency and a figure in seconds, all for the current turn. They appear together in dim text on the line tagged `[usage]`:

```
[usage] in=… cache_read=… out=… | cache_eff=…% | 12.3s
```